**Why a new Agent Battle tunnel also means clearing the agent cache**

A re-minted tunnel gets a different public hostname, and the agent's MCP URL moves with it. For that reason, `rm -f .agent_cache.json` accompanies the tunnel repair in Agent Battle, the Minecraft workshop in anthropics/cwc-workshops. The repair itself is `rm -f /tmp/cf-tunnel-8888.log && ./setup.sh`. The `cwc-fix` command lists this pair of steps for an unreachable tunnel, a case that it labels as belonging to SOLO mode.